A freelance developer named Tomás maintains a Zoom chat integration for a tutoring company. Its API calls stop working whenever a tutor's credentials run out, and he has to decide at what moment his code should renew them.

Two alternative refresh strategies appear in the Team Chat API token management example of the partner-built Zoom plugin, found in Anthropic's knowledge-work-plugins GitHub repository.

The first is to refresh "just-in-time": the app makes its API call and refreshes the token when that call fails with token expiry.

The second is to refresh proactively, using the per-user `expires_at` value, which is stored as an absolute timestamp. The app refreshes when this condition holds:

```
now >= expires_at - 60s
```

The condition becomes true 60 seconds before the stored expiry time, so the refresh can start before the token lapses. Tomás can adopt either strategy, since the example joins them with "or".